Two co-founders of a language-learning newsletter disagree about their Threads posts. One thinks opening with a question draws more response, and the other prefers opening with a surprising word. They want to settle it with a limited trial instead of more debate.

The skill for this is `threads-content-experiments`, part of the Threads Insights - Automations.app plugin that Automations.app lists in the Claude marketplace. It designs a bounded organic Threads test for hooks, topics, formats or calls to action. The founders' dispute is about hooks, the opening lines of a post, which is one of the four things the skill can build a test around. Its job is the design of the test, and the test it designs is bounded and organic. A later trial on topics, formats or calls to action would fall under the same skill.